**`The file backups are still being copied. Nothing was changed. Try again in a moment.`**

This Claude Code message can appear when you restore code soon after running `/branch`. At that moment Claude Code can still be copying the file backups to the new session, so the restore does not go ahead and nothing is changed. To recover, open `/rewind` and select the same point again.

```text
/rewind
```